A team planning self-hosted Managed Agents sandboxes on Claude Models on Google Cloud (Anthropic managed) should expect to write its own worker. The standard instructions covering pre-built workers and environment keys are not valid for this Anthropic-operated service on Google Cloud. One more Managed Agents capability has to be left out of the design, because the platform does not offer it: MCP tunnels.